**Seeing progress on agent-run migrations at Block**

To follow how a team of people and AI agents is advancing through a code migration coordinated by Claude Fable 5, Block relies on a workspace of shared channels and threads where both kinds of participant work next to each other. Block's Head of AI Capabilities, Bradley Axen, credited it in October 2026 with giving great visibility into the team's progress. The workspace, which Block has made open source, is called Buzz.